**Q: Implied covenant of good faith and fair dealing: what elements does the claim-chart skill start from, and do New York and California differ?**

Citing Restatement (Second) of Contracts § 205 and CACI 325, the claim-chart skill in Anthropic's claude-for-legal repository lists five baseline elements. A contract existed. The plaintiff did all or substantially all that the contract required. All conditions for the defendant's performance occurred. The defendant unfairly interfered with the plaintiff's right to receive the contract's benefits. The plaintiff was harmed by that conduct. According to the template, most states recognize the claim, but it is not an independent tort in New York, where that is limited to the insurance context. In California it requires a contract and is a separate cause of action, distinct from breach of contract. Local law controls over this baseline.